MCP servers and skills extend Claude Code in different ways. Connecting an MCP server is how you add custom tools alongside the built-in ones. A skill is a reusable prompt-based workflow that you write for Claude. Writing one creates no new tool entry, because Claude Code runs skills through the `Skill` tool that already exists.